When a Java project is built with Gradle and needs to call the Claude API, one dependency line brings in the library. The line names the group, the artifact and the version in a single quoted string, with 3.27.0 as the version in this example:

```kotlin
implementation("com.anthropic:anthropic-java:3.27.0")
```

That declaration is the Gradle installation of the Anthropic SDK for Java, which works with Java 8+.